**Removing the grayed-out predictions from Claude Code's prompt input**

The gray predicted text that shows up where you type in Claude Code is called a prompt suggestion. One control for it is the **Prompt suggestions** toggle in `/config`, which stores its state in the `promptSuggestionEnabled` setting. An environment variable wins over that setting: with `CLAUDE_CODE_ENABLE_PROMPT_SUGGESTION` set to `false`, suggestions stay off whatever the toggle says. To apply it each time `claude` runs, put it in `~/.claude/settings.json`:

```json
{
  "env": {
    "CLAUDE_CODE_ENABLE_PROMPT_SUGGESTION": "false"
  }
}
```